Opus is represented by seven models in the Claude Console's builder for Claude Managed Agents: `claude-opus-5-6`, `claude-opus-5-5`, `claude-opus-5`, `claude-opus-4-8`, `claude-opus-4-7`, `claude-opus-4-6` and `claude-opus-4-5-20251101`. Sonnet is represented by four: `claude-sonnet-5-6`, `claude-sonnet-5-5`, `claude-sonnet-5` and `claude-sonnet-4-6`. An agent can be built on any of these eleven, and the builder is in beta on each of them.